A `tool_result` block is how your application answers a browser use tool call in the Claude Messages API. The next request includes a `user` message holding one result for each `tool_use` block Claude sent. Every result carries the matching `tool_use_id` and echoes `"toolset_name": "browser"`.

```json
{
  "role": "user",
  "content": [
    {
      "type": "tool_result",
      "tool_use_id": "toolu_01UvHU5cDyTZ2vXKf5wCkPqR",
      "toolset_name": "browser",
      "content": [
        { "type": "text", "text": "link \"Documentation\" [ref_1]" }
      ]
    }
  ]
}
```